A tractor dealer's repair-guidance chat loads a thick service manual at the start of each Claude Messages API conversation. A technical lead asks for evidence before banning a routine that switches the request's effort level between turns.

One measurement speaks to this. In a raw-API probe on a current top-tier Claude model, the full prefix was re-billed on 3 of 3 switches of top-level effort. Among 9 continuations that kept the same effort, none re-billed it. In other words, the prompt cache, which lets later turns reuse a stored prefix, was lost at each switch and held whenever effort stayed put.

The result fits the general warning that a mid-conversation change of top-level effort can invalidate all or part of the cache. Since it covers one model, the team should re-measure in its own app, watching `cache_read_input_tokens` before and after a switch.